A Java build may depend on more than one artifact from the Claude API SDK, and after the upgrade to the release for API version `2026-10-21` they all share one license. That license is the Apache License, Version 2.0, while earlier versions continue under MIT. No code has to be modified for it. The rule for recognizing an affected dependency is simple: the relicensing covers every `com.anthropic` artifact.